**I figured the `anthropic-version` and `anthropic-beta` headers were only for api.anthropic.com. Do they change or disappear when I list sessions through AWS or Google Cloud?**

They stay the same. The List Sessions curl requests for Claude Platform on AWS and for Google Cloud (Anthropic managed) send the same two headers, with the same values, as the request to `api.anthropic.com`:

```bash
-H 'anthropic-version: 2026-10-21' \
-H 'anthropic-beta: managed-agents-2026-04-01'
```

The first gives the API version, and the second names the Managed Agents beta that `GET /v1/sessions` is called with. The parts that differ between platforms are the URL, the authentication and how the workspace is identified. Authentication is an Anthropic API key on `api.anthropic.com`, SigV4 signing on Claude Platform on AWS, and a Google Cloud access token on Google Cloud.